**Q: Claude Code says my MCP server "was not saved to" my `.claude.json`. Did anything get written? Why would that happen?**

Your change didn't reach `~/.claude.json`. Commands such as `claude mcp add` report `was not saved to`, and `claude mcp remove` reports `was not removed from`. Other Claude Code processes may have held the file locked, or the file may be read-only or protected by a sandbox.

For a read-only or sandbox-protected file, make the file named in the message writable and repeat the add or remove, or run the command outside the sandbox. For a lock, rerun with `CLAUDE_CODE_CONFIG_LOCK_WAIT_MS` set to a longer wait in milliseconds, such as `60000`; Claude Code reads that variable from v2.1.318.